Hikers point a birdwatching app at a sighting, and its agent on the Claude API streams a reply containing three lookups: a range map, recent local sightings and a call recording. The app runs none of them until the whole reply has arrived, so the first lookup sits unused while Claude writes the others.

A streamed response already signals when each call is complete, because every tool call ends with its own `content_block_stop` event. The agent loop can launch an independent, read-only tool at that event, while the rest of the response is still streaming. The range-map lookup qualifies, since it changes nothing and needs no other result.

Two safeguards apply. Before launching, validate the parsed input against the tool's schema. Once the response ends, read its stop reason: keep the early result if it is `tool_use`, and discard it for any other value.